**`open`, `start ""`, and `xdg-open` for testing `claude://` links**

Three commands, one per operating system, test a Claude Desktop deep link, meaning a URL in the `claude://` scheme. Each example opens a new chat with "Hello" prefilled in the prompt field, and the system launches Claude Desktop first if it isn't running.

On macOS, run `open` in Terminal:

```
open "claude://claude.ai/new?q=Hello"
```

On Windows, run `start ""` in Command Prompt:

```
start "" "claude://claude.ai/new?q=Hello"
```

On Linux, run `xdg-open` in a terminal:

```
xdg-open "claude://claude.ai/new?q=Hello"
```